**Learning about a pause as it happens**

Sessions in Claude Managed Agents, a beta feature, sometimes stop until you supply input, for instance when a tool under the `always_ask` permission policy waits for approval. Receiving events from the session event stream is one way to follow this. An application that wants a notification whenever a session pauses for input has another option, which is to subscribe to webhooks.